`documents-reviewed.yaml` tracks document review for one investigation matter. Its template comes from the internal-investigation skill in the employment-legal plugin of Anthropic's claude-for-legal repository. The file carries the work-product header from the plugin config, names the matter, keeps two counters that both start at 0, records a last-updated date and holds a `documents` list that is empty at first.

```yaml
# [WORK-PRODUCT HEADER — per plugin config ## Outputs — differs by role; see `## Who's using this`]
matter: "[matter name]"
total_reviewed: 0
total_surfaced: 0
last_updated: "[ISO date]"
documents: []
```